A credit risk officer's firm depends on many outside institutions: some finance its trades, some hold its assets, and some run the venues where it trades. He cannot read every headline or rating change on all of them, and he wants a regular watch kept.

Anthropic's guide "The AI investment firm" describes counterparty monitoring for this purpose in its chapter on middle-office risk management. Scheduled agents, meaning agents that run on a schedule, do the watching. They follow three kinds of information: ratings, spreads and news. The counterparties that the guide names are prime brokers, exchanges and custodians, and it extends the coverage to other counterparties as well. The agents watch these counterparties through credit-data connectors. The guide groups this work with model validation as one of its four main use cases for risk teams.